Farah, a policy researcher, gives her checking agent the same topic list she gave her drafting agent. Thin drafts pass, because any paragraph that mentions a topic counts as covering it.

In Outcomes, part of Claude Managed Agents (beta), the `description` tells the writer agent what to make and the `rubric` tells the grader agent how to check it. A rubric works when it draws lines the grader can test. The Claude Cookbook's EV-charging example asked the writer to cover demand charges and named-operator economics, while the rubric required "a $/kW figure or a % of operating cost" and "the SEC filing itself", not a press release. The grader rejected two drafts on those lines, and the task wording alone would have let both through.

For each topic, Farah should state the specific number, unit or source type that counts as sufficient and put that in the rubric.